**The `(input=value)` form**

`(input=value)`, placed after a classifier's name in a Claude Approvals condition, reads a run of that classifier made with the given input. An input is a value that a rule can set for a run. The prebuilt `claude/code_review` classifier, which reports whether Code Review passed, has an input called `level` that accepts `quick`, `standard`, or `deep`:

```text
"claude/code_review(level=deep) = pass"
```

Claude Approvals is in public beta for Team and Enterprise organizations.